Anthropic's July 9, 2024 announcement of prompt evaluation in the Anthropic Console opened with its reasons for the work. It said that prompt quality significantly affects the results of AI-powered applications. It also called crafting high-quality prompts challenging, because the task requires deep knowledge of what an application needs as well as expertise with large language models. Anthropic said it had streamlined the process in order to speed up development and improve outcomes.